**My `file_exists` grader fails even though the file is clearly sitting in the workspace. My scaffold script put it there and Claude edited it. What gives?**

The `file_exists` grader in Claude Code plugin evals (`claude plugin eval`) isn't a general check on workspace contents. It passes when a file that Claude created matches the `path` glob, and only files created during the run count. A file your script wrote before Claude started doesn't qualify.

Its two options are `path` and `exists`:

```yaml
---
type: file_exists
path: "reports/*.md"
---
```

Add `exists: false` to invert the check, so that it passes when Claude created nothing matching the glob. To grade the contents of a file in the workspace after the run, use a `regex` or `llm` grader pointed at `{ source: file, path: <path> }`.